A Claude Managed Agents session budget cannot cover models that have no list price. Creating a budgeted session returns a 400 when its agent uses an unpriced model, and the same applies to any roster agent it may delegate to, including the advisor's model. If a budgeted session is already running and its usage comes to include an unpriced model, changing the budget is rejected, and removing the budget is how to resume.